Inspect, Ramp's internal background agent, gets more of its sessions from automations than from humans, CTO Rahul Sengottuvelu said in Anthropic's "Office Hours with Boris Cherny" interview. He explained that there is some sort of trigger every time. Some sessions are scheduled at a certain time of the day, and others come from external systems. A session then kicks off and sometimes notifies people in channels or by DM (direct message).